A Bundle credential, whose ID starts with `apc_`, behaves in two special ways around its secret in the Claude Tag API, a beta for Claude Enterprise organizations. First, every request that sends the secret moves `updated_at` (`updatedAt` in Java and PHP, `UpdatedAt` in C# and Go), although other requests that alter nothing write nothing. Second, once a person replaces the secret in claude.ai, the credential's ID returns `404`.